**Q: Our SSO test passed, so I assume everyone at the company can still get into Claude once we enforce it. Anything I'm missing?**

A passing test isn't the only thing to check. Enforcing single sign-on (SSO) for Claude or Claude Console can leave users unable to log in if they are not correctly assigned to the Anthropic app in your Identity Provider (IdP), such as Okta or Google Workspace. Once SSO is required, "Continue with SSO" is the login option users must use, and "Continue with email" is no longer a choice. Before turning on **Require SSO for Claude** or **Require SSO for Console**, review the Anthropic app's assignments in the IdP and confirm that each person who needs access is assigned. This applies to Team plans, Enterprise plans and Console organizations.